**Example `assume_role` upstream in `gateway.yaml`**

An `assume_role` block sits inside an Amazon Bedrock upstream entry of the Claude apps gateway (Claude Code v2.1.281 or later). In this cross-account example the upstream is named `bedrock-isolated`, and `auth: {}` means the gateway's own role, which only calls STS. `role_arn` names the role to assume. Uncomment `external_id` when the role's trust policy requires one; `${BEDROCK_ROLE_EXTERNAL_ID}` resolves from an environment variable at boot.

```yaml
upstreams:
  - name: bedrock-isolated
    provider: bedrock
    region: us-east-1
    auth: {}
    assume_role:
      role_arn: arn:aws:iam::222222222222:role/claude-gateway-bedrock
      # external_id: ${BEDROCK_ROLE_EXTERNAL_ID}
```